**Q: Full signature of Voyage's Python embed call? And which model names should I use?**

The embeddings guide in Anthropic's Claude Cookbooks gives this specification for Voyage AI's method:

```
voyageai.Client.embed(texts : List[str], model : str = "voyage-2", input_type : Optional[str] = None, truncation : Optional[bool] = None)
```

`texts` is the list of strings to embed and is the only argument without a default. `model` is the model's name. `input_type` states the type of the input text, and `truncation` decides whether inputs are cut to fit the context length; both are optional and default to `None`. For `model`, the guide recommends two options: `voyage-2`, which is the default, and `voyage-code-2`.